`client.beta.messages.create` serves for a background compaction request (beta, Claude API) just as for any turn; adding `compaction={"type": "summarize"}` and `betas=["compact-2026-09-04"]` makes it ask for a summary. The language's own concurrency tool runs it. In Python, the program records the message count, submits the call with a copy of the history, and proceeds to the next turn without waiting.

```python
executor = ThreadPoolExecutor(max_workers=1)

sent = len(history)
pending = executor.submit(
    client.beta.messages.create,
    model="claude-opus-5-6",
    max_tokens=16000,
    system=SYSTEM,
    betas=["compact-2026-09-04"],
    messages=history.copy(),
    compaction={"type": "summarize"},
)
```